`webhook_endpoint_id` is the only path parameter of the Claude API's beta `regenerate_signing_secret` call for organization webhooks. It is a string containing the ID of the webhook endpoint whose signing secret will be replaced, and its maximum length is 2048. The value fills the placeholder in the path:

```
POST /v1/organizations/webhooks/{webhook_endpoint_id}/regenerate_signing_secret
```

The request must also include `anthropic-beta: webhooks-2026-10-07`.